**Argo CD user. Short version of changing a value on the Claude Enterprise MCP tunnel? And what do I do when a procedure has nothing for Argo?**

Three steps:

1. Edit the values in the Application.
2. Start a manual sync.
3. Watch the rollout with `kubectl`:

```bash
kubectl -n mcp-tunnel rollout status deployment/mcp-tunnel
kubectl -n mcp-tunnel get pods -l app.kubernetes.io/component=gateway
```

The change is complete when the old pods are gone and each new pod is Ready (connected to Anthropic).

As for the second question, fall back to the Helm instructions wherever Argo CD has none of its own. The same rule covers `kubectl apply` installs, Kustomize included. Check any `networkPolicy` edit before you sync, because it reaches the running pods immediately.